Being locked out of a Claude account does not cut off help with exporting data, deleting the account or sorting out a subscription. Anthropic handles those three kinds of request from users who are unable to sign in. The request begins at the Help Center, where the message icon sits in the lower right corner; after opening a conversation there, the user picks "I can't login."